**Question:** Got an array of similarity scores, one per tool. How does the Claude Cookbook recipe turn that into a ranked list?

**Answer:** It sorts the indices, keeps the last `top_k`, and reverses them so that the highest score comes first. This is the end of the `search_tools` function in the Python recipe "Tool search with embeddings" (November 24, 2025):

```python
top_indices = np.argsort(similarities)[-top_k:][::-1]

results = []
for idx in top_indices:
    results.append({"tool": TOOL_LIBRARY[idx], "similarity_score": float(similarities[idx])})
return results
```

`similarities` holds the cosine similarity between the query and each tool, `top_k` is the number of tools wanted (default 5), and `TOOL_LIBRARY` is the list of tool definitions. Each result is a dictionary that pairs the full tool definition under `"tool"` with its score, as a Python float, under `"similarity_score"`.